**I manage a support team and spend hours reading tickets. What would Chatbase's analytics show me, and are they only useful to support managers?**

For managers, the analytics in Chatbase, the Claude-powered support platform, help spot trends quickly. Anthropic's case study gives the example of multiple customers facing issues with one specific integration. A manager who sees such a pattern can drill down into the relevant tickets to understand the root cause, with AI-powered analysis taking over from manual review of conversations. The usefulness extends past support, according to the case study: product teams use the analytics to identify improvement opportunities, and executives use them to make data-driven decisions about customer experience improvements.